An agent that reconciles invoices for a freight broker has to call a carrier's API on port 8443. The developer already allowed the carrier's hostname and expected every port to be covered. On a self-hosted Claude Managed Agents server, the egress gateway's host list is stricter than that.

`egress.allowed_hostnames` (`CMA_EGRESS__ALLOWED_HOSTNAMES`) holds the exact public hostnames that sandboxes can reach through the gateway. A bare entry such as `api.example.com` allows port 443 for `https` URLs and port 80 for `http` URLs. An entry that names a port, such as `api.example.com:8443`, allows only that port. The broker therefore needs the second form:

```yaml
egress:
  gateway_enabled: true
  allowed_hostnames:
    - api.example.com:8443
```

The snippet omits the gateway's required settings: `gateway_key_file`, `ca_cert_file`, and `gateway_proxy_address`. The host list has no default, and the server doesn't start if it is set without `egress.gateway_enabled: true`.